A platform engineer, Hiro, is moving his team from Google Cloud's Agent Platform (formerly Vertex AI, managed by Google) to Claude Models on Google Cloud (Anthropic managed), the Claude API run by Anthropic and reached through a Google Cloud project. On one machine, Claude Code's `/status` does not show `on Google Cloud` in the `API provider` line. Hiro suspects the leftover Vertex switch and plans to strip it from every setup script.

That work is unnecessary, because `CLAUDE_CODE_USE_VERTEX` can stay set. The variables to remove in this situation are three others: `CLAUDE_CODE_USE_BEDROCK`, `CLAUDE_CODE_USE_FOUNDRY`, and `CLAUDE_CODE_USE_ANTHROPIC_AWS`. He deletes those from the shell and from the settings files, confirms that `CLAUDE_CODE_USE_ANTHROPIC_GOOGLE_CLOUD` is `1` and that `claude --version` prints 2.1.307 or later, and then restarts Claude Code.